Ingrid organized her data team's review rules like a tree: one backend rules file that points onward to a database rules file. Automated reviews follow the backend rules and miss the database ones.

Claude Code's Code Review follows includes one level deep. An include is a line in the root `REVIEW.md`, the review instructions file, holding only `@` and a file name. An `@` line inside an included file, or inside a subdirectory `REVIEW.md`, stays as plain text. Skill files are handled differently. A Markdown link to another file isn't an include either.

Ingrid flattens the tree by listing every file in the root `REVIEW.md`:

```markdown
# Review instructions

@review-backend.md
@review-database.md
```

Both files sit at the repository root. With `REVIEW.md` read from a protected branch, Code Review puts each file's contents in place of its line.